**Newbie question: I sent a list of documents to Claude as a batch. How do I know which answer belongs to which document?**

Give every request a custom ID, your own label for it, and read that label back from each result. The Claude Message Batches API returns results in any order, so the third result may have nothing to do with the third request. Never match by position. In the Go SDK the field is `CustomID`, set on each `anthropic.MessageBatchNewParamsRequest` and present on each result:

```go
for stream.Next() {
    result := stream.Current()
    fmt.Println(result.CustomID)
}
```

Here `stream` is the value returned by `client.Messages.Batches.ResultsStreaming`. A label that maps to your own records, such as a document's ID, makes the lookup simple.